The design sketch for a local newsroom's election-night tool has four boxes of glue code: announce the available helpers to Claude, copy their files somewhere runnable, pick the right helper, and chain helpers together.

Agent Skills, which are folders of instructions, scripts and resources, already cover all four. When a Messages API request to a supported model such as `claude-opus-5-6` lists Skills in `container` and includes the code execution tool, loading runs in four stages:

1. **Metadata discovery:** each Skill's name and description are given to Claude in the system prompt.
2. **File loading:** the files are copied into the container at `/skills/{skill-name}/`.
3. **Automatic use:** Claude loads and uses a Skill when it is relevant to the request.
4. **Composition:** several Skills work together on a complex workflow.

The newsroom can list `xlsx`, `pptx` and its custom style Skill, then ask for vote tables and slides in one message.